**Choosing an upgrade hold by GKE version**

Buying time to migrate self-hosted Claude Managed Agents sandboxes to the Agent Sandbox `v1beta1` API starts with reading the cluster's GKE version. On a 1.36 patch older than 1.36.3-gke.1767000, or on 1.37, configure the maintenance exclusion `no_upgrades` and plan around the cap that GKE puts on its length. On 1.35, or on 1.36.3-gke.1767000 and later 1.36 patches, the exclusion to configure is `no_minor_upgrades`. Whichever one applies, complete the migration while it is still in force.